**Q: I recently became a Maintainer on an MCP area. When I'm unsure about a call, I figure the safe move is to send it up to the Core Maintainers. Is that expected?**

The expectation runs the other way. SEP-2148 (the MCP Contributor Ladder, created 2026-01-15) makes delegation the default in Model Context Protocol governance: decisions belong at the lowest appropriate level. This lets the project move quickly and preserves Core Maintainer bandwidth for cross-cutting concerns.

When in doubt, make the decision at your own level and document it. Escalate only in three situations: you are blocked, the decision has project-wide implications, or the process explicitly requires escalation.